**Q: Checking before I try this mid-incident: if I type "@Claude roll it back" with claude-tag-oncall installed, it asks me first instead of acting immediately, yes?**

Yes. Requests for an action go to `incident-investigate`, the claude-tag-oncall skill that triages alerts and incidents, reports findings a human can check, and fixes things where possible. When someone asks it for an action such as "@Claude roll it back", the skill restates the action and waits for the person to confirm. The plugin's README gives matching rollout advice: work alongside the skill on real incidents, check its findings, and let it carry out the fixes you confirm.